**Why some cost rows show no workspace**

After breaking Claude API costs down by workspace, you may find rows with a null where a workspace identifier would be. Those rows are the spending of the default workspace: Anthropic's Usage & Cost Admin API sets `workspace_id` to null for it in `cost_report` results. JSON null parses to `None` in Python, so a report can attach its own label to such a `result` entry:

```python
label = result.get("workspace_id") or "default workspace"
```